Two models of the Claude 4.6 generation have differently shaped IDs on Amazon Bedrock. Claude Sonnet 4.6 is `anthropic.claude-sonnet-4-6`, while Claude Opus 4.6 is `anthropic.claude-opus-4-6-v1`. Code that builds Bedrock IDs from a name and version needs to treat Opus 4.6 separately for this reason. The difference exists because Opus 4.6 was the final Bedrock ID to carry the `-v1` suffix, which Anthropic stopped using from Sonnet 4.6 onward.